# Four mistaken beliefs about streaming from Claude

**"Printing a streamed reply means parsing events by hand."** The Anthropic Python SDK exposes the text of a Claude Messages API stream directly:

```python
import anthropic

client = anthropic.Anthropic()

with client.messages.stream(
    model="claude-opus-5-6",
    max_tokens=1024,
    messages=[{"role": "user", "content": "Hello"}],
) as stream:
    for text in stream.text_stream:
        print(text, end="", flush=True)
```

**"Each `message_delta` reports the tokens used since the previous one."** The `usage` numbers in a `message_delta` event are running totals, and adding them together overstates the count. The event's `delta` is also where the final `stop_reason` and `stop_sequence` appear, for example `"delta": {"stop_reason": "end_turn", "stop_sequence": null}` alongside `"usage": {"output_tokens": 15}`.

**"Omitting thinking removes thinking events from the stream."** The thinking `display` setting changes what `thinking_delta` events hold. Under `"omitted"`, every `thinking` block still sends one or more of them, each with an empty `thinking` string. Under `"summarized"`, they carry a summary of the thinking. Both settings finish the block with a `signature_delta`, and its `signature` has to stay with the block.

**"A summarized setting shows the summary live on every model."** Claude Opus 5.6 and Claude Sonnet 5.6 do not stream summaries while they think. The summary for a block comes after that block's thinking is over, and a block might not get one. A client whose timeout resets only on visible text can therefore give up too early. On these two models, an empty `thinking_delta` should count as evidence of progress.